Values starting with `slch_` identify channels in the Anthropic Terraform provider's `anthropic_beta_claude_tag_slack_workspaces` data source. For the `model` and `reply_mode` settings, such a value is returned in the read-only attribute `slack_channel_id`, and that one attribute name is used in two places. It gives the channel's own identifier in the `slack_channel` level and the parent channel's identifier in the `slack_parent_channel` level, both nested under `items.sources.model` and `items.sources.reply_mode`.